**`tool_choice` when migrating from Claude Fable 5 to Claude Fable 5.2**

`tool_choice` governs tool calling in a Messages API request. Its forced forms, `{type: "any"}` and `{type: "tool", name: "..."}`, work on Claude Fable 5 and return a 400 error on Claude Fable 5.2. Replace them with `auto`:

```text
tool_choice: {"type": "auto"}
```

Add an explicit instruction naming the tool and set `strict: true` on the tool, or switch to JSON outputs. The instruction belongs in the `user` turn, or in a mid-conversation `role: "system"` message, where supported, when the application requires the call. Strict tools and JSON outputs are unavailable in organizations with customer-managed encryption keys.